A `null` in `status.reason` doesn't show that your response was lost. In Enterprise Frontier Safeguards (beta), the file for a closed Safety Case, Anthropic's request to investigate a set of messages, can hold this value even if Anthropic has your team's response. Writing another response file won't help, because Anthropic ignores files written after closure. On Claude Platform, read the same Safety Case through the Safety Cases API, where a reason is always given.